**Does the main agent wait for its subagents? (Claude Agent SDK)**

By default it does not. A subagent, a separate agent instance handling a focused subtask, is launched in the background, and the main agent receives the report in a later turn. You can recognize this case by the Agent tool result carrying `status: "async_launched"`. The exception is when Claude cannot take its next step without the report. Then the Agent tool call blocks, and its result has `status: "completed"`.